**Interview question with a model answer: long conversations on the Claude API**

*Question.* A coding assistant makes dozens of Claude API calls per session over a history that only grows. It already uses prompt caching and context editing, which clears older content on the server. A colleague proposes adding a message thread and turning caching off. How do you respond?

*Model answer.* First I would test the fit. A message thread lets calls after the first send only new messages. It suits many calls over one append-only history, provided that each gap between calls, tool time and user pauses included, is shorter than a thread lasts, and that there is something heavy to stop uploading. This assistant has the call count, the append-only history and a long accumulated prompt. The gaps still need checking.

Second, caching stays on. A thread caches nothing, and the model reads the full conversation on every call either way. The thread is measured on top of caching, with caching enabled in both the threaded and unthreaded versions.

Third, threads have field rules and a set of unsupported features, and every latency lever already in play has to be checked against both. Context editing deserves particular attention, since it and compaction (server-side summarizing) serve the same long conversations that threads do.

If the thread excludes context editing, I would measure the two as alternatives: one version with the thread and one with context editing. Whatever stands in for the excluded lever changes what the model reads, so I would check recall on the eval again.

*Scoring note.* Weak answers treat a thread as a substitute for caching, or assume that it combines with every other lever.